**Q: Is there a way to go through the business rules one at a time inside Claude Code instead of scrolling a long file?**

A: The code-modernization plugin's live pane has a review deck for that purpose. Open it with this pane command:

```
/modernize-review-pane [flagged|p0|all] [filter]
```

The deck pages through rule cards in the band above the prompt. Each card shows the rule, its citation, its Given / When / Then, the suspected defect, and the question for an SME (subject-matter expert). Once a rule has a verdict, the card also shows that verdict and the reviewer's note. The first argument chooses which rules appear, with `flagged` as the default, and the filter matches an id, a domain, a title or a cited file.